**Design note: a job that watches user profiles for enforcement changes**

Anthropic can open an enforcement action, meaning a restriction or a ban, on a Claude Platform user profile. It sends no webhook events for these changes, so this job lists profiles at regular intervals.

*Change detection.* The job stores `enforcement_status` and `enforcement_actions` for each profile and compares each new reading with the previous one. It ignores `updated_at`, because changes to those two fields don't reliably move that timestamp.

*Unknown values.* Anthropic can add values to the enforcement fields. The job maps anything it doesn't recognize to a fixed fallback:

- An unfamiliar `enforcement_status` counts as `restricted`.
- An unfamiliar `enforcement_actions[].type` counts as `restriction`.
- An unfamiliar `enforcement_actions[].reason` counts as `unspecified`.
- An unfamiliar `enforcement_actions[].action` counts as `null`.

*Request header.* The job's `anthropic-beta` header must not include `user-profiles-2026-09-04` or any earlier user profiles beta. With one of those present, responses lack both fields and the `enforcement_status[]` filter returns a `400`. Other betas can stay in the header.

*Platform limit.* Results from Claude Platform on AWS aren't treated as a dependable report. A profile there sometimes shows its open action, but it can also show `unrestricted` and an empty list while an action is open.